**A conversation during onboarding**

On her first day with the team's Claude API integration, Priya read through the Anthropic Java SDK and brought her questions to Tomas.

**Priya:** The compiler never makes me catch anything from this client. Is that an oversight?

**Tomas:** It's deliberate. The SDK uses no checked exceptions. They're verbose to handle, and they push people to deal with errors at a level of abstraction where nothing useful can be done. They're also tedious to propagate and awkward with lambdas, and both of those come from the function coloring problem. Kotlin left them out too.

**Priya:** Then `Model`. I expected a Java `enum`.

**Tomas:** Think about what happens when the Claude API is updated and responds with an enum value that our build has never seen. A plain `enum` isn't trivially forward compatible, so that could be a runtime exception. The SDK uses open, enum-like classes to avoid it.

**Priya:** And the fields are `JsonField<T>`. Plain `T` would be shorter.

**Tomas:** Shorter, yes, but the wrapper does three jobs. It allows undocumented API functionality to be used, it validates the response lazily against the expected shape, and it tells an absent value apart from an explicit null.

**Priya:** Last one. These request and response types look like natural data classes.

**Tomas:** Adding a field to a data class isn't backwards compatible. The SDK doesn't want a breaking change every time a class gains a field, so it skips them.